An `@Claude` mention guarantees a response from Claude Tag, which is Claude working in a Slack workspace. The mention isn't the only trigger. Claude may also respond to a message that doesn't mention it when it judges that a reply is warranted. After it has been mentioned in a thread, it follows the rest of that thread and may reply there without another mention. Include the mention whenever you need a reply for certain.